`status: "running"` stays in force for an async tool call on the Claude Messages API until a later `tool_result` for the same call says otherwise. If the application abandons the conversation at that point and sends it again later, Claude reads a call that still looks active and might wait for a result that never arrives.

```json
{
  "type": "tool_result",
  "tool_use_id": "toolu_01",
  "content": "Job 12: 120 of 228 tests done so far. FAILED test_login",
  "status": "running"
}
```

An application that stops work should end every such call with a `failed` result, except where it can still deliver the call's real outcome.